Under `anthropic` (the Claude API) and `bedrock` (Amazon Bedrock), two values of `inference.provider`, a self-hosted Claude Managed Agents server looks for a model newer than its release in the provider's model list. Usually that is enough, and no setting has to change. The lookup isn't guaranteed to succeed, though. When the server hasn't found the model, an attempt to save an agent that names it fails with `model is not supported`.